**Q: Say a Ramp employee's AI usage shoots up one month. What happens next?**

They get asked what they are working on. Staff Software Engineer Austin Ray said on Anthropic's "Office Hours with Boris Cherny" that he thinks both he and CTO Rahul Sengottuvelu have done this. When someone suddenly becomes a top spender in a month, far above their norm, they reach out with something like, "hey, what are you working on? It looks like you're spending a lot. I'm curious."

The follow-up depends on the answer. If the work is platformizable, meaning it could become a shared platform, Ray offers to work together and expand its impact, and getting costs down can come later. If the spending is a mistake, he helps the person fix it.